Controller Wei Lin asked for the accounting system's credentials to be grouped under the name "Finance" and assumed the grouping would keep them with her team. Her admin points out that the group is applied to the whole Slack workspace.

In Claude Tag, that group is a bundle, and a bundle doesn't isolate anything by itself. Isolation comes from where the access applies. If the bundle holding finance credentials applies only to one private channel, sessions in every other channel run as if that credential doesn't exist. If the same bundle applies to a workspace or to all of Slack, every channel beneath it gets that access, and anyone in those channels can ask Claude to act with the credential.

The fix is for the admin to apply the Finance bundle to Wei Lin's private channel and to nothing broader.